To end the agent's work on a single GitHub pull request, you have two options: comment `@claude stop`, or take the `claude-pr-steward-watching` label off. Either action stops PR Steward there. If the goal is to keep it off your future pull requests or restrict it on them, open **Settings > Code** on claude.ai and go to **PR Steward** (https://claude.ai/settings/claude-code#pr-steward). PR Steward is the pull request repair agent that Anthropic offers in public beta on Team and Enterprise plans.